# Design note: a test double for `client.Beta.Bedrock` in Go

Our admin service calls the Anthropic Go SDK's beta namespace `client.Beta.Bedrock`, which holds `Agents`, `Sessions` and `MemoryStores`. We want a fake that records each call's HTTP verb and path and returns the right type.

**Naming.** Inputs are named `anthropic.BetaBedrock...`. Most outputs are named `anthropic.BetaManagedAgentsBedrock...`, but not all of them, so the fake cannot derive type names by rule alone. `Sessions.Delete` is one exception: it returns `*anthropic.BetaManagedAgentsDeletedSession`.

**Updates are POST requests.** For agents, sessions and memory stores alike, `Get` and `Update` share a path and differ in verb.

| Resource | `Get` | `Update` | Result of both |
|---|---|---|---|
| `Agents` | GET /v1/agents/{agent_id} | POST /v1/agents/{agent_id} | `*anthropic.BetaManagedAgentsBedrockAgent` |
| `Sessions` | GET /v1/sessions/{session_id} | POST /v1/sessions/{session_id} | `*anthropic.BetaManagedAgentsBedrockSession` |
| `MemoryStores` | GET /v1/memory_stores/{memory_store_id} | POST /v1/memory_stores/{memory_store_id} | `*anthropic.BetaManagedAgentsBedrockMemoryStore` |

Agent calls take the `agentID` followed by `anthropic.BetaBedrockAgentGetParams` or `anthropic.BetaBedrockAgentUpdateParams`.

**Sessions.** Our own interface copies the arguments and results we use:

```go
type sessionStore interface {
	New(ctx context.Context, params anthropic.BetaBedrockSessionNewParams) (*anthropic.BetaManagedAgentsBedrockSession, error)
	Get(ctx context.Context, sessionID string, query anthropic.BetaBedrockSessionGetParams) (*anthropic.BetaManagedAgentsBedrockSession, error)
	Update(ctx context.Context, sessionID string, params anthropic.BetaBedrockSessionUpdateParams) (*anthropic.BetaManagedAgentsBedrockSession, error)
	Delete(ctx context.Context, sessionID string, body anthropic.BetaBedrockSessionDeleteParams) (*anthropic.BetaManagedAgentsDeletedSession, error)
	Archive(ctx context.Context, sessionID string, body anthropic.BetaBedrockSessionArchiveParams) (*anthropic.BetaManagedAgentsBedrockSession, error)
}
```

The fake records POST /v1/sessions for `New`, DELETE /v1/sessions/{session_id} for `Delete`, and POST /v1/sessions/{session_id}/archive for `Archive`.

**Memory stores.** `MemoryStores.New` maps to POST /v1/memory_stores and `MemoryStores.Archive` to POST /v1/memory_stores/{memory_store_id}/archive. One fixture of type `*anthropic.BetaManagedAgentsBedrockMemoryStore` serves `New`, `Get`, `Update` and `Archive`.